`sora2-i2v` is the slug under which the QuickDesign skill, in the anthropics/claude-plugins-community repository, documents Sora 2 Image-to-Video. Its entry lists the category `video_generate`, the provider `kie` and the status opt-in. The skill describes Sora 2 as a cinematic single-shot model whose native audio mix is cleaner than Seedance's. Two things are missing from it, according to the skill: a reference grammar, meaning labels such as `@Image1` that point to reference images in a prompt, and any audio-continuity primitive for carrying sound from one clip to the next.